# Decision guide: does this job fit a dynamic workflow?

In a Claude Code dynamic workflow, Claude authors a full JavaScript orchestration script, hands it to the `Workflow` tool, and the runtime executes it in the background, spawning subagents. The feature needs Claude Code v2.1.154 or later; from Python, Agent SDK 0.2.90 and later bundle a compatible CLI. Four questions help size a job against it.

**How many agents in total?** One run is capped at 1,000 agents. A fact-check with one verifier and one skeptic for each of 10 claims is far below that, whereas one agent for each of 1,500 items exceeds it.

**How much parallelism?** No more than 16 agents run at the same moment, and a machine with limited CPU cores gets fewer. Work beyond the concurrency limit waits in a queue until a slot frees up.

**Might the run be interrupted?** Stopping is recoverable as long as you stay in the same session. If your process would continue in a new session, plan for a fresh start instead of a resume.

**Can the token budget absorb a retry?** Stages can fail, as when an agent exhausts its structured-output retries. A failure notification is emitted and Claude typically relaunches the workflow. Completed agents answer from cached results and the retry mostly repeats the failed stage, yet the cost still goes up.

A workflow suits tasks that outgrow one context window, that need verification enforced by structure, or whose orchestration is worth keeping. For a few delegated tasks, ordinary subagents are enough.